**Comprehensive bundling in Agent Skills**

Comprehensive bundling is the recommended habit of including complete API docs, extensive examples and large datasets in an Agent Skill's directory. It is affordable because of how tokens are counted. A reference, data or documentation file consumes no context tokens until Claude actually reads it. A utility script run through bash can execute without its full contents being loaded, so only its output consumes tokens. The cost of a file begins at the moment it is accessed.